**Wiring your secret store into a customer token refresh**

Your own secret store holds each linked customer's tokens, so Anthropic's Python refresh sample for Linked billing, in the Claude Platform OAuth beta, cannot read or write them without code from you. Supply a reader and a writer, and change the exception caught around the final write from `OSError` to whatever your store raises. If several replicas run the refresh, add a lock they all share, because the in-memory `connection_locks` dictionary never reaches other processes. The two functions to fill in are these:

```python
def load_tokens(connection_id: str) -> ConnectionTokens: ...
def save_tokens(connection_id: str, tokens: ConnectionTokens) -> None: ...
```